**`results_url` of a Message Batch**

`results_url` is a field of the Message Batch object in the Claude API, typed as a string or null. It gives the URL of a `.jsonl` file that contains the results of the batch's requests, and it is specified only once processing ends. In the Claude API example it follows the form `https://api.anthropic.com/v1/messages/batches/<batch id>/results`:

```json
"results_url": "https://api.anthropic.com/v1/messages/batches/msgbatch_013Zva2CMHLNnXjNJJKqJ2EF/results"
```

Results in the file are not guaranteed to follow the order of the requests, so the developer-provided `custom_id` of each request is what matches results to requests.